**Decision Guide: When a Differentiation Plan Runs Long**

The `k12-lesson-differentiation` skill in Anthropic's k12-teacher-skills repository builds a teacher plan alongside three tiered student documents. When a draft is too dense or presses against a page cap, the skill's output contract determines what changes and what stays.

**Is the full text of the standard pasted more than once?** Keep a single verbatim quotation. Replace each other appearance, whether it grounds a prerequisite or points to a forward connection, with the standard's code and a gist of ten words or fewer. Full standard text is never re-pasted.

**Do Below, At and Above each get their own paragraph for the same phase?** Three back-to-back multi-sentence paragraphs are not permitted. Place the three versions side by side so that a teacher can compare them, and hold each to about 25 words or fewer.

**Is an aside buried inside a paragraph?** Check its length. Misconception watch-fors, confer prompts and deployment guidance that need more than one sentence are set apart as their own notes.

**Does a section continue as prose for more than about half a page?** It must be restructured before any document is made. The three options are a table, bullets, or a split into two sections.

**Could the rationale notes be cut to save room?** No. Check O4 requires the teacher plan to include `Why this works (1)` and `Why this works (2)`, and these sections cannot be dropped to meet page caps. Other content is tightened instead. Shrinking them to a platitude does not work either: each has to name a specific tier design choice together with a stated reason, and a generic line such as "scaffolds help learners" fails the check.